**PHP dev here. What does a tool definition look like for the Claude tool runner?**

It is an instance of `Anthropic\Lib\Tools\BetaRunnableTool`. The Anthropic PHP SDK's tool runner (beta) executes tools when Claude asks for them, and each tool supplies two named arguments. `definition` is an array holding `name`, `description` and `input_schema`, the JSON schema for the parameters. `run` is the closure that carries out the call.

```php
use Anthropic\Lib\Tools\BetaRunnableTool;

$calculateSum = new BetaRunnableTool(
    definition: [
        'name' => 'calculate_sum',
        'description' => 'Add two numbers together.',
        'input_schema' => [
            'type' => 'object',
            'properties' => [
                'a' => ['type' => 'number', 'description' => 'First number'],
                'b' => ['type' => 'number', 'description' => 'Second number'],
            ],
            'required' => ['a', 'b'],
        ],
    ],
    run: fn (array $input): string => (string) ($input['a'] + $input['b']),
);
```

You write the schema yourself as nested PHP arrays.